**We have no client certificates set up. What else can a self-hosted Claude Managed Agents server present when it calls our assertion callback?**

A bearer token works. With the `oauth_exchange` credential supplier, the `auth` setting inside the `assertion` block controls how the server authenticates to the callback, the HTTP service you build to return signed assertions. To have the server read a bearer token from a file, write:

```yaml
auth: { type: bearer_file, token_file: /etc/callback/token }
```

If you adopt client certificates later, switch the type to `mtls` and name the certificate and key files:

```yaml
auth: { type: mtls, cert_file: /etc/callback/client.pem, key_file: /etc/callback/client.key }
```

In both forms, the settings hold file paths rather than the credential itself.